A recipe-planning assistant loses its earlier reasoning in some chats. Its maintainer wants one number to track across fixes, plus a way to find the responsible code.

On Claude Mythos 5.1, preserved thinking binds each `thinking` block to the top-level `system` prompt, the `tools` and the messages before it. Editing those between requests breaks the binding. After a replay with `drop_block`, which drops failing blocks, the baseline is the share of conversations that have a first break.

For debugging, the first-break turn is what to compare against the application code. The maintainer logs a client-side digest per request: a hash of the canonical `system`, of the name-keyed `tools`, and of `messages` up to each replayed thinking block. The request where that digest changed is the request after the edit.